**Q: I've scripted Fusion for years. If `isToolpathValid` comes back true, surely quote-build can just read the time?**

A: No. The quote-build skill in Claude for Manufacturing treats `isToolpathValid` as necessary but not sufficient, noting that a valid toolpath has cut the wrong region before. Its CAM path generates the toolpath, polls `isGenerating` / `hasToolpath`, and clears any existing toolpath before regenerating. It then verifies by geometry: it reads the toolpath points and checks them against the operation's intent, such as outside the boss, inside the pocket or within the hole. For each operation it records the points read, the points inside the intended region, and pass or fail. An operation that fails is not timed.